The tone-by-situation guide in the brand-review skill of Anthropic's Marketing plugin matches tone to the occasion for writing. A product launch should sound excited, confident and forward-looking. During an incident or outage, the tone should be transparent, empathetic and accountable. A customer success story should be celebratory and specific and should credit the customer. Thought leadership should be authoritative, nuanced and evidence-based.